**Bug report: an inventory tool undercounts its lists**

*Component:* a Go command-line tool that counts an organization's Claude Managed Agents (beta) vaults, along with its Message Batches and the available Models.

**Observed.** Vault totals never exceed one page. A colleague's fix then made one shared helper send `after_id` whenever a response contained `has_more`.

**Cause 1: plain list result.** The tool loops over what `client.Beta.Vaults.List` returns. Outside Python and TypeScript, that plain result holds a single page. The Anthropic SDKs for other languages expose the iterator that follows `next_page`, forward only, through a separate method.

**Cause 2: one helper for two schemes.** The Claude API paginates with cursors (position markers from an earlier response) in two ways:

| Used by | Request takes | Response returns |
|---|---|---|
| Most Managed Agents list endpoints | `page` | `next_page` |
| Message Batches, Models, several Admin API endpoints | `after_id` / `before_id` | `has_more` / `first_id` / `last_id` |

The `has_more` boolean looks like a marker for the second row, but some `page`-scheme endpoints return it next to `next_page`. Its presence cannot tell the helper which parameters to send.

**Resolution.** The vault count now uses the Go SDK's auto-paginating method. The helper no longer inspects responses to guess a scheme. Each endpoint is assigned its scheme explicitly in code, using the pagination fields given on that endpoint's reference page.